**So when a data team hooks Claude up to our systems, each agent only gets access to what its task needs, correct?**

Yes, that matches how Anthropic's guide "The AI investment firm" describes it. Data teams connect Claude to the firm's systems through the Model Context Protocol (MCP), and each agent receives only the access its task requires. The systems in question include positions, the security master, and data warehouses, with access set by team and business unit. For anything newly built, the guide adds a design goal: new systems are designed so that an agent can work with them as easily as a person can.